**Several attempts on one refusal's credit**

An application can redeem the same Claude refusal credit repeatedly, for instance after correcting a retry, until 5 minutes have passed since the refusal. Later attempts end in a 400 error or `expired`. This holds outside message threads, where the API stores no state for the credit. It can't be inspected or cancelled through any endpoint, and a token counting request that includes it is rejected. The value in question, part of the fallback credit beta, is `fallback_credit_token`.